An aquarium's feeding-log service turns keepers' notes into daily summaries and is meant to keep running for years. Its developer wants the most secure access that lasts that long and has to tell the AWS administrator exactly what to set up.

For Claude in Amazon Bedrock (the Messages API on the `bedrock-mantle` endpoint), the recommended answer is a Bedrock service role with AWS-managed keys, which gives the most secure long-lived access. The work divides between two people:

1. The administrator provisions the Bedrock service role and grants the developer the `iam:PassRole` permission on that role's ARN (its AWS resource identifier).
2. The developer calls the API, and Bedrock assumes the service role on the developer's behalf.

The developer does not assume this role personally. The Amazon Bedrock documentation explains how to associate the role with requests.